A team running Agent Skills on Claude Platform on AWS may want to review which requests reached the Skills API, the API for creating and managing Skills and Skill versions. The place to look is the logging of the cloud provider, AWS. It is something the team switches on, and the specific log type to enable is AWS CloudTrail data events.